Damiano Bolzoni, co-founder and CTO of the cybersecurity company Kai, singled out one quality when describing Kai's model evaluation. "What stood out about Claude was its consistency," he said, adding that its combination of analysis, depth and instruction-following held up. His team had run side-by-side tests on representative tasks from Continuous Threat Exposure Management (CTEM), the process of identifying, prioritizing, validating and remediating exposures. Kai routes its analysis work across Claude Sonnet and Opus models.